The Primary Owner of a Claude organization is subject to single sign-on (SSO) enforcement even though the account is exempt from SCIM reconciliation. SSO enforcement is applied by email domain. If the Primary Owner's email address is on an enforced domain, that person must authenticate through SSO. The SCIM exemption only means that directory syncs skip the account and preserve its membership and role; it does not change how the Primary Owner signs in.